**I've estimated for years, and my reading is that even if I sign off a text-only job in quote-build, it can only go out as budgetary. Have I got that right?**

You have. In the Claude for Manufacturing plugin's quote-build skill, a path A line is one priced from text specifications with no drawing. At Gate 4 the estimator may release it as a budgetary estimate, but no release, override or yes at Gate 3 turns it into a firm quote. If asked to make it firm, the skill instructs Claude to say in one line that a firm quote needs a drawing. That drawing goes back to step 7 of the `rfq-to-quote` skill as path C2.